A missing constant doesn't block a Swift app from naming a Claude model in Apple's Foundation Models framework. Supply the ID and state explicitly what the model accepts, as with this example ID:

```swift
let model = ClaudeModel(
  id: "claude-experimental-x",
  capabilities: .init(samplingParams: false, effortLevels: [.low, .high])
)
```

Constants for new models are delivered with releases of the beta Claude for Foundation Models package. To see the present set, look up the `ClaudeModel` type in Xcode.